**Closing out a canceled gala in the right order**

When a client cancels an event, a catering company's app removes the planning session. Sometimes an agent's supplier comparison is still going, or is paused, and the removal may be refused with a 400.

The comparison is a workflow run in Claude Managed Agents (beta), a background execution of a program that the agent wrote. A dependable archive or delete follows this order:

1. Send a `user.message` asking the agent to stop its runs, or wait for them to finish.
2. Confirm that each run has its `workflow_run.status_ended`.
3. Send the archive or delete request once the session is `idle`.

An idle session alone isn't enough, because a paused run is still open. Waiting on one can take long: a paused run ends by itself only when its lifetime passes, so asking the agent is the more direct route.